**Just attached our first bucket to a workspace and now the Messages API gives 503 `storage_not_ready`. Broken setup?**

That response is expected during the wait, even when setup succeeded. On Claude Platform, if Messages API requests to the workspace return a 503 error with the code `storage_not_ready`, try again in a minute.

The wait comes from how customer-owned storage starts up in Enterprise Frontier Safeguards (EFS, in beta). When a workspace that had no bucket begins to use your Amazon S3 bucket, the change usually takes effect within 10 minutes. It can take longer, so don't treat 10 minutes as a guarantee.